**The `thinking-display-updates-2026-08-18` beta header**

`thinking-display-updates-2026-08-18` is the beta header that a Messages API request needs in order to set the `display` field of `thinking` to `"updates"` on Claude Opus 5.6. With that beta value, the response carries a summary of each progress update, meaning text between tool calls longer than a sentence or two. The model's reasoning stays hidden.

```python
thinking = {
    "type": "adaptive",
    "display": "updates",
}
```